The Getting Help part of the Claude Code Action FAQ names two places to turn for issues that the FAQ does not cover. The first is the GitHub Issues page of the repository, at https://github.com/anthropics/claude-code-action/issues. The second is the set of example workflows, linked at https://github.com/anthropics/claude-code-action#examples. The FAQ lists them in that order: check the issues, then review the examples.